Someone who needs to learn how to evaluate prompts for Claude will look for lessons on producing test datasets, running an evaluation and grading. Those subjects, with model based grading and code based grading each given a lesson, are taught after a lesson on a typical eval workflow. They make up the module called "Prompt evaluation" in "Claude with Google Cloud's Vertex AI", a Claude Academy course.